`Anthropic::FilePart.new` takes file contents as its first argument, followed by the keywords `filename:` and `content_type:`. In the Anthropic Ruby SDK, the resulting object is passed as `file:` to `anthropic.files.upload`, which lets the caller decide the upload's file name, its content type, or both. The `"..."` below stands in for the desired content type.

```ruby
anthropic = Anthropic::Client.new
file = Anthropic::FilePart.new(
  File.read("/path/to/file"),
  filename: "/path/to/file",
  content_type: "..."
)
file_metadata = anthropic.files.upload(file: file)
puts(file_metadata.id)
```